**Cancelling an MCP Inspector load run and keeping its results**

Pressing Ctrl+C once, or sending SIGTERM, ends an MCP Inspector load test without losing the measurements so far. Calls already under way complete, further ones are not issued, and the summary is printed. Any thresholds that were set are skipped for this run. Someone who doesn't want to wait can press Ctrl+C again to quit at once. Both paths exit `130`, and the graceful one reports `interrupted` as the `stoppedEarly.reason` and as the envelope's `code`.